**Hook events where exit 1 fails a worktree operation in Claude Code**

On many Claude Code hook events, exiting 1 lets the action continue, but two worktree events are stricter. Creating a worktree is aborted by every exit status other than 0 from a `WorktreeCreate` hook, and valid JSON on stdout can't rescue it. Removing one is treated as failed when the hook returns a non-zero status and the directory remains on disk once it finishes, which is the rule for `WorktreeRemove`.